Loomi Connect, the Claude marketplace plugin for Bloomreach Marketing and Search, has one stated prerequisite: a Bloomreach account that has Loomi Connect enabled. Authentication happens through Bloomreach SSO (single sign-on), which the user completes before Claude can work with the accounts. The plugin does not call for separate API keys for Claude.